**Q: Half our audit evidence isn't in files at all. It's tickets in Jira. What now?**

Use Claude in Chrome, which is the option for web-based tools. When change management or incident response evidence lives in Jira, ServiceNow, or another web tool, Claude can read it directly from the browser. During audit prep with Claude Cowork, open the tickets in your browser and ask for what you need:

```
I have Jira open with our change management tickets. Pull the last
6 months of change requests and create a summary document showing we
follow our change management procedure.
```

Claude pulls those change requests and writes the summary document, which covers evidence that your local audit folder doesn't hold.